Four moments trigger hooks in one Claude marketplace plugin: the start of a session, the start of a subagent, the point before a tool call, and the point when Claude finishes responding. The matching hook names are `SessionStart`, `SubagentStart`, `PreToolUse` and `Stop`. The plugin whose listing includes this set of four hooks is Scapegoat.